# Worked example: building a new-session link for the Claude mobile app

A teammate is away from their desk, and you want them to look into a failed deploy with Claude Code from their phone. The Claude app for iOS and Android has a page for starting a new Claude Code session, and a link to `https://claude.ai/code/new` can fill that page in ahead of time. Five query parameters are available: `q`, `repo`, `branch`, `mode`, and `model`.

**Choose the repository.** The `repo` parameter takes a GitHub repository in `owner/name` form, here `acme/web-gateway`.

**Choose the permission mode.** Adding `mode=plan` selects Plan mode, one of Claude Code's permission modes.

**Write the prompt.** Text for the prompt box goes in `q`, which can also be spelled `prompt`. Every value must be URL-encoded, and a space is written `%20`, not `+`. "Find why the deploy failed" becomes `Find%20why%20the%20deploy%20failed`.

The finished link is:

```text
https://claude.ai/code/new?repo=acme/web-gateway&mode=plan&q=Find%20why%20the%20deploy%20failed
```

When your teammate opens it, the app shows the new-session page with `acme/web-gateway` selected, Plan mode switched on, and the prompt sitting in the box. They review it and send it themselves.

**Narrow it to a branch.** Suppose the failing deploy came from a branch named `staging`. The `branch` parameter picks a branch of the chosen repository, and it requires `repo` in the same link:

```text
https://claude.ai/code/new?repo=acme/web-gateway&branch=staging&mode=plan&q=Find%20why%20the%20deploy%20failed
```

The remaining parameter, `model`, takes a model ID and needs the iOS app at version 1.261109 or later, or the Android app at version 1.261118 or later.